**`ant auth login --scope org:admin`**

The command `ant auth login --scope org:admin` is one of two ways to obtain an OAuth access token with the `org:admin` scope for the Claude API:

```
ant auth login --scope org:admin
```

The other way is a workload identity federation (WIF) rule. A token from either origin meets the requirement of the beta federation issuer and federation rule endpoints, which do not accept Admin API keys.